How many beta headers does a video-editing assistant need when it changes tools in two ways? It switches on export tools that were declared in `tools` from the start, and it also introduces plug-in tools whose definitions arrive during the session.

One header is enough on the Claude API. The first style is a change by reference: an appended `role: "system"` message points at a tool. The second is a change by value: the appended message carries the whole definition in a `tool_addition` block. The beta `inline-tools-2026-09-15` enables changes by value and also covers changes by reference, so `mid-conversation-tool-changes-2026-07-01` doesn't need to be sent alongside it.

The placement rules are the same for both styles. In particular, no tool change may come directly after a paused assistant turn, so the app's code should check for that case before appending either kind.